**`disable_parallel_tool_use` applies to the request that carries it**

`disable_parallel_tool_use` switches off parallel tool use in the Claude API, and it must be set on the request whose response returns `tool_use` blocks. Supplying it on a later request leaves earlier tool calls untouched. When the setting appears to be ignored, the likely cause is that it was set too late in the conversation, so check whether it was present on the request that produced the calls.